GitLab's Claude-powered agent offering runs inside the customer's own GitLab environment, according to its Claude Marketplace listing. After introducing GitLab Duo Agent Platform, which orchestrates the agents, and GitLab Orbit, which grounds them in project context, the listing states: "Everything runs inside your GitLab environment, against your code and your controls."